**"Pages beyond `report.html`"**

"Pages beyond `report.html`" is the part of the claude-api skill's report schema, kept under `shared/evals/report/`, that governs additional views in the `/claude-api hillclimb` eval loop. When a user asks for something the report does not show, the view is built as an extra page that sits beside `report.html` and never replaces it. With the lite report, such a request might be a chart, the diff shown on the page, or a dashboard. These pages are made on request and are not offered unprompted.